**Searching for a plugin that may not exist**

The connection dropped as a coffee roaster's script published its first cupping-notes plugin. The developer began writing lookup code to hunt for a half-made plugin before daring to try again.

The Plugins API on Claude Platform has a shorter route: send the same Create a plugin request a second time. A marketplace normally holds only one plugin with a given name, so the repeated request doubles as a test. If it succeeds, the name was free, and the first attempt almost certainly stored nothing. The script continues with the plugin in that successful response.

A `409 plugin_name_taken` answer is the other informative result, and it means looking at who made the existing plugin and when. This test belongs to Create a plugin only. A failed Create a version request is checked by listing versions.